Two markers distinguish why a fund's lockup cell is empty. "— pending [source]" means nothing has answered for the terms yet, or an error blocked the read; "not available" means a platform answered without them, and its own words are shown. A typical lockup for that fund structure is never filled in. Since lockup end dates, redemption windows and gates are usually found in fund documents, Claude is to expect them from the firm's document store, an uploaded statement or the advisor. Anthropic's Claude for Financial Advisors plugin sets out this handling in its `/alts-brief` skill.